Ten minutes before a call with his chief executive, Tomás, a lawyer at an energy company, needs to know whether regulators have published anything new. He would also like to stop relying on his memory to check each time.

Anthropic's Claude for Legal repository handles these two needs with two different tools in its regulatory-legal plugin. For the immediate question, Tomás runs:

```
/regulatory-legal:reg-feed-watcher
```

That command checks regulatory feeds now and reports what is new. For recurring coverage there is reg-change-monitor, an agent that runs on a schedule instead of through a typed command. It performs a regulatory feed sweep with a materiality filter.

Either way, the output is a draft for attorney review and not legal advice, so Tomás verifies it before he briefs anyone.